`/pdf-viewer:open` is a command of the PDF Viewer plugin, defined in the file `pdf-viewer/commands/open.md` of Anthropic's GitHub repository anthropics/knowledge-work-plugins. Its description reads "Open a PDF in the interactive viewer", and its argument hint is `[path-or-url]`, so a file path or URL can be supplied but is optional. The command displays the PDF in the plugin's live viewer. It is intended for cases where the user wants to see the document, not just extract its text.

```
---
description: Open a PDF in the interactive viewer
argument-hint: "[path-or-url]"
---
```